Before replacing a Claude organization's IP allowlist through the Admin API (beta), find out whether an admin or owner could still reach the settings page if the new list turned out wrong. There are two possibilities while the allowlist is on. Either the page opens only from an address that the list contains, reported as `listed_addresses_only`, or it opens from anywhere if the organization has the page available, reported as `any_address`. Try the second from an unlisted address before counting on it. The response to `GET /v1/organizations/ip_allowlist` carries this value in `enforcement.admin_access.type`.